**How close do the amount and date have to be before month-end-prep treats a processor payout and a QuickBooks deposit as the same money?**

Two conditions must both hold. In the reconciliation logic of the month-end-prep skill in Anthropic's Small Business plugin, Claude goes through each processor deposit in the target month and looks for a QuickBooks (QB) deposit that differs from the processor's net amount by less than USD 0.50 and is dated within 2 days of the processor's arrival date:

```
for each processor deposit in target month:
    find QB deposit where:
        abs(QB.amount - processor.net_amount) < USD 0.50
        AND abs(QB.date - processor.arrival_date) <= 2 days
```

When such a match is found, the deposit is marked RECONCILED. A gap of exactly 2 days qualifies, while a difference of exactly USD 0.50 does not.